The head coach at Diego's sports academy is often late to the Monday video review, and the recording bot Diego wrote fails whenever it arrives first. The bot joins on the coach's behalf.

The cause is explained in the Meeting SDK Bot (Linux) guide of the partner-built Zoom plugin for Claude. Joining a Zoom meeting with an OBF ("on behalf of") token requires the owner to be present. The guide therefore has the bot retry at a configurable interval until the owner joins. It adds a circuit breaker, a limit that stops the bot after a set number of attempts. Two fields of the guide's `BotConfig` struct control this:

```cpp
int join_retry_attempts = 5;          // Max join attempts (default: 5)
int join_retry_interval_ms = 60000;   // Constant interval: 60s (default: 1min)
```

The guide suggests increasing `join_retry_attempts` when the owner is often late, within a recommended range of 3 to 10.